Every morning, an agent sends Kwame, a freelance grant writer, a list of new funding calls, and he does not want to see yesterday's entries again. His colleague's agent converts one-off spreadsheets and has nothing to carry forward.

Question 7 of the founder interview in Anthropic's launch-your-agent skill separates these cases by asking, "Should run #10 be smarter than run #1? What should it remember?"

When each run is independent, as with the colleague's agent, the skill adds no memory store, which keeps the build simpler. When the agent should remember preferences, past decisions or what it already processed, the skill configures one memory store, the Claude Managed Agents primitive for knowledge that accumulates across runs. It is set to `read_write`, attached to every session or deployment, and seeded with 2–3 starter memories at launch. Kwame's agent gets this store.